A clinical professor preparing for a new semester needs to see which cases still lack a student and which have something due soon. Two parts of one document answer this. Cases with a "TBD" incoming student are gathered for the professor to assign before the next semester begins, and deadlines falling within 30 days of semester start are drawn from `deadlines.yaml`. Both appear in the cohort summary generated by the `/semester-handoff` skill of the legal-clinic plugin in Anthropic's claude-for-legal repository, the first under the heading "Unassigned".